**No hook registration is needed for custom tools**

Validating a custom tool's input, or touching up its output, takes ordinary code in your event loop once an agent runs on Claude Managed Agents (beta). Each custom call arrives at your process and gets its result from you, so there is a natural spot before the handler and another after it. Code from the Claude Agent SDK's `PreToolUse` and `PostToolUse` hooks goes in those spots. The event to handle is `agent.custom_tool_use`, answered by `user.custom_tool_result`. Built-in tools differ: reviewing all of those calls takes `permission_policy: always_ask`.